Some tasks sent to Claude look straightforward but turn complex when everything is handled in one request. One way to structure such work is to divide the task into several specialized pieces, have all the pieces run at the same time, and then combine their outputs in one closing step. This sequence of split, run in parallel and aggregate is called a parallelization workflow.